**Q: Do I need two Admin API keys, one for cost reports and one for spend limits, in Claude Enterprise?**

No. A single Enterprise Admin API key can hold the scopes of every API your workflow calls. For the Spend Limits API, `GET` endpoints need `read:spend_limits`, and `POST` and `DELETE` endpoints need `write:spend_limits`. The cost endpoint of the Usage and Cost Analytics API also requires `read:analytics`, so a job that finds heavy spenders and then changes their caps needs all three. The organization's primary owner creates the key in claude.ai and selects its scopes at creation, so send them the full list before they start. The Spend Limits API is available only to Claude Enterprise organizations, not to Claude Platform (Claude Console) organizations.